Orange's Claude-powered translation agent model handles core translation tasks at the manga startup. Orange says the agent model "creates translations that feel natural and authentically capture the characters' tone and personality," while traditional machine translation and translation based on large language models (LLMs) struggle with "mechanical accuracy." The Claude versions named in Anthropic's case study of Orange are Claude 3 Opus and Claude 3.5 Sonnet.